**Getting every message after a Ruby tool run completes**

Some programs have no need to react to each of Claude's replies as it arrives and only want the full set of messages at the end. Others steer the first turn by hand and then let the loop go on alone. The Anthropic Ruby SDK's beta auto-looping tool runner covers both cases with one call, which waits for the conversation to end and hands back all the messages together: `#run_until_finished`.

```ruby
first_msg = runner.next_message # one manual step
runner.feed_messages({role: :user, content: "Be more confident"}) # add guidance
all_messages = runner.run_until_finished # finish and collect
```